# FAQ: Identity-Provider Vendors and the MCP Authorization Interest Group

**Our company builds an identity provider (IdP). Do we need approval to take part?**
No. The Model Context Protocol (MCP) Authorization Interest Group has no formal membership or approval step for its channel, its calls or contributions. IdP vendors are among the people it particularly seeks, along with MCP client and server implementers shipping authorization support and operators integrating MCP with enterprise IdPs.

**Where do we start?**
Join `#auth-ig` on the MCP Contributors Discord, then enter an existing thread on your topic or open a new one.

**We implement the Enterprise-Managed Authorization (EMA) extension. Is there still a separate group for it?**
The EMA Interest Group has been folded into the Authorization Interest Group, and `#enterprise-managed-auth-ig` is archived in read-only form. Interoperability and deployment progress across IdP, client and authorization server now goes to the EMA interop thread in `#auth-ig` and to deployment-report slots on the Auth IG Call.

**How often does that call happen, and what does it cover?**
It runs for 45 minutes in a fixed slot every 2 weeks and follows an agenda. Slots usually go to problem pitches, updates on SEPs (proposals in MCP's SEP process) or ext-auth extension drafts, demos of prototypes and reference implementations, and deployment or interoperability reports.

**Does it always take place?**
No. When too little is on the agenda, the call is cancelled in the agenda thread and the slot is held for next time.

**What if our team cannot attend?**
Attending is optional. Taking part asynchronously in the Discord threads is valued equally.